**Missing text and sessions that end on large content**

Oversized content causes two distinct problems on a self-hosted Claude Managed Agents server. If an agent lacks part of a lengthy output and nothing flagged the loss, the text may have come from a custom tool result, which the server shortens without notice; trim it to the essentials yourself. If a session ends after bulky content arrives, suspect a large document or search result, which has to fit the model's context window.